Priya maintains the build pipelines at a logistics firm, and she wants Claude Code to run inside a GitHub Actions workflow. Her team already has accounts with two cloud providers, so she needs to know which ways of signing in are open to her.

The Claude Code Base Action (`anthropics/claude-code-base-action`), the GitHub Action that runs Claude Code in workflows, accepts three authentication methods. The default is the direct Anthropic API, which requires an API key or an OAuth token. The second is Amazon Bedrock, and the third is Google Vertex AI; each of those requires OIDC authentication, the sign-in her workflow performs through the cloud provider's own authentication action.

Bedrock and Vertex use OIDC authentication exclusively. If Priya picks either cloud, she sets up OIDC in the workflow. If she wants to use an API key or OAuth token, she stays with the default Anthropic API.